**Writing the ticket for our admin: what do they click for EFS?**

*I'm handing this off to a colleague with admin rights. We want to offer Enterprise Frontier Safeguards to customers through Claude Models on Google Cloud (Anthropic managed). What instructions should the ticket contain?*

The job is accepting the Enterprise Frontier Safeguards (EFS) terms, which is the first setup step for an approved company and is done as an admin. Give your colleague this sequence:

1. In the Claude Console, go to the Grants or Programs page at platform.claude.com/settings/grants.
2. Click **Open Verification Portal**.
3. Follow the terms-acceptance steps for Claude Models on Google Cloud (Anthropic managed).

On Claude Platform on AWS, the Console page and the button are the same, but the admin follows the acceptance steps written for that platform. Contacting your Anthropic account team comes next.